A pest-control company's advice tool logs each request as answered when the agent stops. Reviewing logs ahead of a model upgrade, its developer wants declined requests counted separately and isn't sure how to spot them.

Claude Managed Agents (beta) emits `session.status_idle` when the agent has nothing more to do. Two fields on that event matter: `stop_details` (`stopDetails` in Java and PHP, `StopDetails` in C# and Go) and `stop_reason` (`stopReason` in Java and PHP, `StopReason` in C# and Go). The turn counts as refused when either has the type `refusal`. In Python:

```python
if event.type == "session.status_idle":
    refused = any(
        field and field.type == "refusal"
        for field in (event.stop_details, event.stop_reason)
    )
```

Checking one field alone isn't enough. Even with both checks, a refusal that gives no details can look like an ordinary end of turn, so the log may not catch every case.